**Q: How much faster is making a video with Runway Agent than stitching it together across separate AI tools?**

According to Runway, work that took its customers' teams days across multiple tools often comes together in hours with Runway Agent, its creative agent that uses Claude as the reasoning layer. The comparison is with the older workflow, in which a team making a 30-second spot with AI worked across five or six tools: a language model for the script, an image model for keyframes, a video model for each shot, audio models for voice and music, and an editor. The days-to-hours claim is Runway's own, reported in Anthropic's customer story, and it describes what often happens rather than every project.